**Q: What kinds of safety signals should pause a trial, according to the FDA protocol template in the clinical-trial-protocol skill (anthropics/healthcare)?**

A: Section 9.4.6 has you define them and offers examples of findings that might trigger a safety review: the overall number of serious adverse events (SAEs), the number of occurrences of a particular type of SAE, severe adverse events or reactions, or increased frequency of events. Describe which safety findings would prompt temporary suspension of enrollment and/or study intervention use until a safety review, either routine or ad hoc, is convened. Also state whether the halting rules pertain to the entire study, specific study arms, participant subgroups or other components of the study.